Leaving the sandbox chart for later lets you correct restored records first when you restore self-hosted Claude Managed Agents on Kubernetes. Check whether you use autoscaling before anything else, because stopped autoscaled servers stay stopped after an ordinary `helm upgrade` and must be started with the two steps for autoscaled servers. The deployment that brings up the server alone uses `kubernetes/server/chart` and runs in the old archive's top directory:

```bash
helm upgrade cma-server kubernetes/server/chart --namespace cma-server -f cma-server-values.yaml --wait
```